The MCP Server Best Practices reference in Anthropic's mcp-builder skill gives two rules about how an MCP server signals errors. First, the server should use standard JSON-RPC error codes. Second, it should report tool errors within result objects, not as protocol-level errors. In the reference's TypeScript example, a failed tool operation is reported by returning a result object that has `isError: true` alongside its `content` array.